While tidying up, Rashid, a systems administrator at an insurance broker, finds several buckets registered with the company's Claude organization that nobody needs. He wants to know which will disappear immediately.

The registrations are External Storage, buckets in the organization's own cloud account, and the Claude API's beta Organization endpoints remove them with Delete External Storage:

```
DELETE /v1/organizations/external_storage/{external_storage_id}
```

Deletion happens at once for storage in three conditions: pending configuration, available, or active but never attached. One exception applies to all three. If an Enterprise Frontier Safeguards workspace policy lists the storage, it is not deleted at once.

Any other storage gets a 400 response that says what to do next, so Rashid reads the message before acting. On `draining` storage, the 400 can mean that the delete started a removal that can't be undone.